Reviewing a DAO's ledger, a treasurer finds the totals cluttered by junk token drops, network fees and lines that were already merged into summaries. On another day she wants only the movements between the organization's own wallets. The TRES Finance `subTransaction` query has boolean filters for each case, which the tres-rollup-rules skill in the TRES Finance plugin for Claude Code lists by exact name:

- `excludeRollups: true` leaves out sub-transactions that are already rolled up, meaning consolidated by a rollup rule.
- `excludeGasFees: true` leaves out gas and fee sub-transactions.
- `excludeSpam: true` leaves out spam.
- `internalTransfer: true` returns internal transfers only.

For the cluttered totals she would set the first three. For the wallet-to-wallet view she would set `internalTransfer: true`, which selects a category where the others remove one.